Letting the SDK drive Claude's browser loop involves listing your beta browser toolset instance under `tools` and closing it when the run ends. TypeScript closes it with `await browser.close()` inside `finally`; Python uses `with MyBrowser(...) as browser:`. Here `MyBrowser` is a custom driver class over your automation `backend`. The loop comes from the tool runner, `client.beta.messages.toolRunner`, named `tool_runner` in Python.

```typescript
const client = new Anthropic();
const browser = new MyBrowser(backend);
try {
  const runner = client.beta.messages.toolRunner({
    model: "claude-opus-5-6",
    max_tokens: 1024,
    tools: [browser],
    messages: [{ role: "user", content: "Open example.com" }],
    stream: true,
    runToolsEagerly: true
  });
  for await (const stream of runner) {
    console.log(await stream.finalMessage());
  }
} finally {
  await browser.close();
}
```